**Q: Is the "Strategic Relevance" line only in the Corp Dev version of the S&P Global tear sheet? And it's about what the buyer gains, right?**

Right on both counts. In the S&P Global tear-sheet skill from Anthropic's financial-services repository, the line is unique to the Corporate Development (Corp Dev) version. It is one sentence, synthesized from data, on why the target is attractive to an acquirer. The skill calls for a neutral analytical perspective instead of the target's marketing language, framing what an acquirer gets and not what the target is.

The skill's good example: "Dominant position in commodity price benchmarks with regulatory moat and 70%+ gross margins — a capital-light, high-barrier data asset." Its bad example, which it likens to a press release: "The world's leading provider of financial data and analytics."